**Compatibility tables: models, platforms and SDK versions named in July 2026 Claude Platform releases**

Before adopting a feature, check the three things a release can restrict: the model, the platform and the client version.

**Models**

| Model | Mid-conversation system messages (July 15, 2026) | Added to Dreams (July 10, 2026) |
|---|---|---|
| Claude Fable 5 | listed | listed |
| Claude Mythos 5 | listed | not in this entry |
| Claude Opus 4.8 | listed | not in this entry |
| Claude Sonnet 5 | not in this entry | listed |

The Dreams column shows only the models added that day, while Dreams was in research preview. Claude Opus 5 followed on August 1, 2026.

**Platforms.** Mid-conversation system messages, meaning system messages sent partway through a conversation, were listed for the Claude API, Claude in Amazon Bedrock and Claude Models on Google Cloud (Google managed). They needed no beta header. The July 15 entry was a correction, so it took precedence over earlier availability notes.

**SDK versions.** As of July 2, 2026, these releases sent the `agent-memory-2026-07-22` beta header instead of `managed-agents-2026-04-01` on all Claude Managed Agents memory store calls:

| SDK | Version |
|---|---|
| Python | 0.116.0 |
| TypeScript | 0.110.0 |
| Go | 1.56.0 |
| Java | 2.48.0 |
| Ruby | 1.55.0 |
| PHP | 0.36.0 |
| C# | 12.35.0 |
| CLI | 1.16.0 |

Matching the version was not always enough. Code that set `betas` explicitly on a memory store call had to swap `managed-agents-2026-04-01` for `agent-memory-2026-07-22` in that list. Keeping the old value and adding the new one sent both headers, which returned a `400` error.